An internal tools developer adds three slash commands to the `commands/` folder of his team's Claude Code plugin. None of them appears after installation, and he has spent an hour checking file names for typos.

The likely culprit is his `plugin.json`. When that file sets the key matching a default component folder such as `commands/`, the folder is ignored, which used to happen silently. Claude Code 2.1.140 (May 12, 2026) made plugins warn about it. The warning was shown in three places: `/doctor`, `/plugin`, and this command:

```
claude plugin list
```

On 2.1.140 or later he can check any of the three. If the warning names `commands/`, he knows the matching key in `plugin.json` is what keeps his folder from loading, and he can look there instead of at the file names.